**Sandbox binary settings in Claude Code**

`sandbox.bwrapPath`, `sandbox.socatPath` and `sandbox.ripgrep` are Claude Code's sandbox binary settings. Each one points at an executable, and Claude Code runs that executable. For that reason, when an organization delivers any of them through server-managed settings (central configuration for Claude for Teams and Claude for Enterprise), the user must approve them in sessions where Claude Code shows the security approval dialog. A user who rejects them causes Claude Code to exit.